Sprinto, a plugin in the Claude marketplace, helps authorized organization users manage people, according to its listing. Its people and access tools include:

```
action__ACCESS_USER_REVIEW_ACTION
action__ADD_MANUAL_BG_CHECK
action__ADD_STAFF_ROLE
action__ADD_SYSTEM_GROUP_MEMBERSHIP
```

One name begins with ACCESS and refers to a user review action. The other three begin with ADD and refer to a manual "BG" check, a staff role and system group membership.